Starting, changing or ending an account's base plan through the Zoom API is tied to master-only scopes. Subscribing an account is a write operation, `billing:write:subscribe_plan:master`. Changing the plan is `billing:update:plan:master`, and cancelling it also uses the update verb rather than delete: `billing:update:cancel_plan:master`. No `:admin` versions are listed. These mappings for the Zoom Billing base-plan endpoints appear in the granular OAuth scopes reference bundled with the Zoom plugin in anthropics/knowledge-work-plugins.